# Five industries, five metric sets: a comparison

The competitive-analysis skill in Anthropic's anthropics/financial-services repository instructs Claude to begin the analysis for a competitive landscape deck by naming the 3-5 metrics that the industry really runs on. This is Step 0 of its workflow, and the chosen metrics are meant to be used consistently for each competitor. The skill lists these sets:

| Industry | Key metrics |
|---|---|
| SaaS | ARR, NRR, CAC payback, LTV/CAC, Rule of 40 |
| Payments | GPV, take rate, attach rate, transaction margin |
| Marketplaces | GMV, take rate, buyer/seller ratio, repeat rate |
| Retail | Same-store sales, inventory turns, sales per sq ft |
| Logistics | Volume, cost per unit, on-time delivery %, capacity utilization |

In the abbreviations, SaaS is software as a service, ARR is annual recurring revenue, NRR is net revenue retention, CAC is customer acquisition cost, LTV is lifetime value, GPV is gross payment volume and GMV is gross merchandise value.

The sets differ in length. SaaS has five metrics, retail has three, and payments, marketplaces and logistics have four each, so all of them fall inside the 3-5 range.

Only one metric is shared. Take rate appears for both payments and marketplaces, but payments pairs it with GPV, attach rate and transaction margin, while marketplaces pair it with GMV, buyer/seller ratio and repeat rate. Retail is measured through same-store sales, inventory turns and sales per square foot, and logistics through volume, cost per unit, on-time delivery percentage and capacity utilization.

For an industry outside these five rows, the skill's instruction is to pick the metrics investors and operators benchmark on.